**Q: When a guest gets added to a Slack channel where Claude has been helping us, will people be told that its behavior changed, or do they have to figure it out?**

Claude Tag tells them when **How should Claude work in channels with guests** is set to **Restrict** or **Channel only**. As the first guest joins a channel where Claude had been replying, it posts a short notice saying how it responds while guests are present. When the last guest leaves, it posts another notice saying it's back to the channel's usual setup.

Claude doesn't post these notices in a channel shared across workspaces or in one shared with another company.